A product manager is scoping an assistant that fills in supplier forms, and she asks her Python developer for a list of everything Claude could be offered in a browser.

The answer is the member list of `browser_toolset_20260801`, the beta browser toolset in the Anthropic Python SDK. A member is one tool in the family. For pages and tabs there are `navigate`, `list_tabs`, `new_tab`, `switch_tab` and `close_tab`. Reading and looking use `read_page`, `get_page_text`, `read_console`, `read_network`, `find`, `screenshot` and `zoom`. Pointer members are `left_click`, `right_click`, `middle_click`, `double_click`, `triple_click`, `hover`, `left_click_drag`, `left_mouse_down`, `left_mouse_up`, `mouse_move`, `scroll` and `scroll_to`. The rest are `form_input`, `file_upload`, `type`, `key`, `hold_key`, `wait` and `javascript_exec`.

The developer's driver implements them, and any member it does not override is sent as `enabled: false`. Unless the `configs` option enables them, `file_upload`, `read_console`, `read_network` and `javascript_exec` stay off.